**Q: My understanding is that I have to finish the company research task before initiating-coverage will let Claude start on the model. Is that how it works?**

No. In Anthropic's initiating-coverage skill (equity-research plugin, anthropics/financial-services repository), company research from Task 1 is only optional business context for Task 2, Financial Modeling. What Task 2 requires is access to company financial data, in one of three forms: the latest 10-K and recent 10-Qs from SEC EDGAR for a public company, financial statements or estimates for a private company, or historicals that you have already extracted. A pre-extracted file needs 3-5 years of clean income statement, cash flow and balance sheet data. If this input verification fails, the skill tells Claude to stop and obtain financial statements (a 10-K or equivalent) before proceeding.